**Account Level Versus Extension Level in the Zoom Phone API**

Two Zoom Phone resources, inbound block rules and fax logs, can be reached for a whole account or for one extension. The Phone endpoint inventory in the partner-built Zoom plugin (anthropics/knowledge-work-plugins) shows the difference in their paths: the extension versions begin with `/phone/extension/{extensionId}`, and the account versions carry no extension ID.

| Task | Account level | Extension level |
|---|---|---|
| Block rules path | `/phone/inbound_blocked/rules` | `/phone/extension/{extensionId}/inbound_blocked/rules` |
| List rules (GET) | `ListAccountLevelInboundBlockRules` | `ListExtensionLevelInboundBlockRules` |
| Add a rule (POST) | `AddAccountLevelInboundBlockRules` | `AddExtensiontLevelInboundBlockRules` |
| Delete a rule (DELETE) | `DeleteAccountLevelInboundBlockRules` | `DeleteExtensiontLevelInboundBlockRules` |
| Fax logs path | `/phone/fax/logs` | `/phone/extension/{extensionId}/fax/logs` |
| Get fax logs (GET) | `GetAccount'sFaxLogs` | `Getuser'sfaxlogs` |

The add and delete operation IDs for extension rules are spelled "Extensiont" in the inventory, while the list operation ID uses "Extension".

Account-level block rules have one more operation. PATCH `/phone/inbound_blocked/rules/{blockedRuleId}` updates a single rule (`UpdateAccountLevelInboundBlockRule`). The Inbound Blocked List tag lists only GET, POST and DELETE for an extension's rules.

Inbound blocked statistics belong to the account, although their path contains `extension_rules`. GET `/phone/inbound_blocked/extension_rules/statistics` lists them (`ListAccountLevelInboundBlockedStatistics`), and DELETE on the same path deletes them (`DeleteAccountLevelInboundBlockedStatistics`). One level deeper, PATCH `/phone/inbound_blocked/extension_rules/statistics/blocked_for_all` marks a phone number as blocked for all extensions (`MarkPhoneNumberAsBlockedForAllExtensions`).